**I'm new to all this and learn best from working code. Are there example projects for Zoom's video SDK on Linux, ideally some with a desktop UI?**

The video-sdk/linux skill in the partner-built Zoom plugin lists three GitHub sample repositories for the Zoom Video SDK for Linux. `zoom/videosdk-linux-raw-recording-sample` is the official raw data sample, showing raw audio and video capture. For a desktop interface there are two quickstarts under the `tanchunsiong` account: `tanchunsiong/videosdk-linux-qt-quickstart` for Qt6 UI integration and `tanchunsiong/videosdk-linux-gtk-quickstart` for GTK3 UI integration. Choose the Qt or GTK project according to the toolkit you plan to use, and the raw recording sample if your goal is capturing media.